**Where Greenhouse, Lever, Ashby and Workable fit**

Greenhouse, Lever, Ashby and Workable are the four applicant tracking products named as connector options by the `human-resources` plugin, which Anthropic publishes in its knowledge-work-plugins repository. None of them arrives pre-configured, because the plugin has no included MCP server for that type of tool. All four fall under the ATS category, which the plugin's files write as `~~ATS`.